Two API keys sit in the password manager at a piano-tuning dispatch service. The developer keeps swapping them, because whichever one she gives Terraform, part of her configuration is refused.

On the Claude API, the Anthropic Terraform provider accepts each kind of key for a different group of resources. A Developer API key scoped to a workspace works for Claude Managed Agents resources, such as agents, environments and vaults, but for no organization resources. An Admin API key doesn't work for Managed Agents resources.

The Admin API key is accepted for workspaces, workspace members, external keys, OpenTelemetry destinations and organization user data sources. To change workspace members, external keys or OpenTelemetry destinations, she should use a token with the `org:admin` OAuth scope instead. Service accounts and federation resources accept neither key and need an `org:admin` token.